# Decision guide: update a service account's membership, or add it explicitly?

An administrator who wants a service account to hold a particular role in a workspace has two calls to choose between in the Claude API's beta organization API. Work through these questions in order.

**Is the service account archived?** If so, the update endpoint is not an option. Archived service accounts cannot be updated, and Update Service Account Workspace Member rejects such requests. It likewise returns 400 for an archived workspace.

**What kind of membership does the account have?**

- *Explicit membership:* use Update Service Account Workspace Member, the endpoint that changes a service account's role in a workspace. Call `POST /v1/organizations/workspaces/{workspace_id}/service_accounts/{service_account_id}`. It requires an OAuth access token with the `org:admin` scope and does not accept an Admin API key.
- *Implicit default-workspace membership:* the update endpoint cannot change it. Add the service account explicitly with `POST /workspaces/{workspace_id}/service_accounts` to set a role there.

The two paths are easy to tell apart. The update path ends with a specific `service_account_id`, while the add path stops at `service_accounts`.

**Which role should the update send?** The `workspace_role` body parameter has the type `BetaNoBillingWorkspaceRole` and accepts `"workspace_user"`, `"workspace_restricted_developer"`, `"workspace_developer"` or `"workspace_admin"`. Pick exactly one, because the new role replaces the current role and is not added beside it.

As an example, a service account that is an explicit `workspace_developer` and should become a `workspace_user` needs one update call with the body `{"workspace_role": "workspace_user"}`.